**Worked example: moving a Legacy ZDR organization onto EFS**

Consider an organization with a Legacy Zero Data Retention (ZDR) arrangement and access to Enterprise Frontier Safeguards (EFS, in beta on Claude Platform). Its admin enables EFS on two workspaces.

*Workspace A is new.* The admin creates it on the Workspaces page of the Claude Console, selecting **Enterprise Frontier Safeguards**, a bucket and no custom key. The bucket selection doesn't apply at once. In the gap, Sealed Safety Data (prompts, responses and model reasoning, encrypted in Anthropic's format) might land in Anthropic-managed storage. Neither the workspace being new nor the organization's Legacy ZDR arrangement prevents that. The admin therefore sends only test requests with no sensitive data and watches `slab/` and `safeguards-data/slab/` in the bucket. The first new object appears at 14:05, so real traffic waits until 14:15, ten minutes later.

*Workspace B already exists on **Legacy ZDR** and has never had a bucket.* The admin opens the Data retention page, switches from **Organization** to Workspace B, selects the EFS card, then a second bucket, and saves. This case is the exception. Because B is an existing Legacy ZDR workspace receiving its first bucket, Anthropic retains no more of its data than on Legacy ZDR while the selection is pending.

One variation would add a step. If the organization also held a Business Associate Agreement (BAA) with Anthropic, the Console would present a required checkbox about protected health information on both occasions, once for A and again for B.